First rule out absence, then rule out null, and only then read the value: that order works for examining one raw property of a Claude API response in the Anthropic Java SDK. Absence from the JSON shows up through `isMissing()`, and a literal null through `isNull()`. Reading uses `asString()`, which returns `Optional<String>`, or alternatives such as `asNumber()` and `asBoolean()`. When the value isn't the documented type, this line attempts deserialization into an application class named `MyClass`:

```java
Optional<MyClass> myObject = id.asUnknown().map(value -> value.convert(MyClass.class));
```

The variable `id` came from `_id()` on a response, and these checks and readers are methods of its class, `JsonField`.